Claude Opus was the first model in Nate Schmidt's moon-landing test, as told in Anthropic's July 2026 customer story about Cursor. The Cursor engineer wired it into a programmable space-flight simulator, gave it a one-line prompt to build a rocket and land it on the moon, and let it run on a second monitor for twelve to sixteen hours. It would launch, run out of fuel in orbit, add a lot more fuel, and then fail to clear the atmosphere because the rocket had become too heavy. The run produced no result.